Fast, predictable, cited results from S&P Global data, with the customer in full control of orchestration, tool selection and execution: this is what one Claude marketplace listing claims for its plugin. The listing says the results are obtained using defined parameters and structured queries. The plugin that it describes is S&P - Deterministic Retrieval, built by Kensho.